Chloe is adding machines to her company's Claude Code self-hosted runner pool, and the key a colleague handed her does not let them join. Two kinds of key can be minted for a pool, and the Claude Compliance API (`GET /v1/compliance/activities`) shows which kind was issued.

`claude_code_runner_pool_secret_minted` records the minting of a registration key, which runners present to join the pool. `claude_code_runner_pool_proxy_key_minted` records an administrator minting an agent proxy key, which a customer-run agent proxy trades for short-lived proxy tokens. An agent proxy key cannot register runners.

Chloe filters on both names with `activity_types[]`. If only the proxy type turns up, she probably holds the wrong key and needs a registration key. The feed cannot supply it, since neither key is ever recorded.